**Our repo uses snake_case everywhere, so I set `name: release_notes_for_claude` in my Agent Skill. All lowercase, so it should be valid?**

Lowercase alone isn't enough, and this value has two problems. The `name` field in an Agent Skill's `SKILL.md` frontmatter accepts only lowercase letters, numbers, and hyphens, which rules out underscores. It also cannot contain the reserved words `anthropic` or `claude`, and yours ends in `claude`. Follow the shape of the template value `your-skill-name`:

```markdown
---
name: release-notes
description: Drafts release notes from a list of changes. Use when the user asks for release notes or a changelog.
---
```

Digits are allowed, so `release-notes-2` works too. Keep the value within 64 characters and free of XML tags.